**Three environment variables behind `/diff`**

Three environment variables are read by the plugin that draws Claude Code's `/diff` pane. Two carry the Claude Code prefix, `CLAUDE_CODE_SESSION_KIND` and `CLAUDE_CODE_DISABLE_FILE_CHECKPOINTING`, and the third is `HOME`. The plugin is the `diff` mod, one of seven mods that ship inside Claude Code, and it fetches each value with `env.get` on `$`, the object its hooks are handed as `($, e, next)`.